Which kind of credential will your model gateway check on each model call? Answer that first when you put a gateway in front of a self-hosted Claude Managed Agents server with `inference.provider: gateway`. A single key that lasts a long time calls for `env`. Tokens that expire soon call for `oauth_exchange`. Tokens that Microsoft Entra ID issues to the Azure identity of the server itself call for `azure`. Write the chosen value in `inference.credentials.supplier` (`CMA_INFERENCE__CREDENTIALS__SUPPLIER`). The server does not pick one for you: the setting is required with the `gateway` provider and comes with no default.